**Q: A tool call failed in the middle of an MCP sampling loop. How do I tell the assistant it didn't work?**

Set `isError` to true on the result. `ToolResultContent`, the Model Context Protocol (MCP) block that gives a tool's result back to the assistant, has an optional boolean `isError` that says whether the tool use resulted in an error. When it is true, `content` typically describes the error:

```json
{
  "type": "tool_result",
  "toolUseId": "call_abc123",
  "content": [{ "type": "text", "text": "Weather lookup failed" }],
  "isError": true
}
```

The default is false, so successful results can omit the field, while a failed call needs it set explicitly to be flagged as an error. `ToolResultContent` is deprecated as of protocol version 2026-07-28 (SEP-2577) and remains in the specification for at least twelve months.